Priya, who maintains manuals for an equipment maker, wants proof that her PDF skill stays out of requests that aren't its business. Her first idea is to test it with a coding request that has nothing to do with documents.

Anthropic's skill-creator skill, found in the claude-plugins-official GitHub repository, warns against that. It says "Write a fibonacci function" as a negative test for a PDF skill is too easy and doesn't test anything. Among should-not-trigger queries, the 8-10 eval prompts marked `"should_trigger": false`, the most valuable are near-misses: queries that share keywords or concepts with the skill but actually need something different. Skill-creator suggests adjacent domains, ambiguous phrasing where a naive keyword match would trigger but shouldn't, and queries that touch on something the skill does in a context where another tool is more appropriate. The negative cases should be genuinely tricky.